**Briefing for a platform team: Claude API, Google Cloud, or Microsoft Foundry**

*Request.* Application teams want client-side fallback, the Claude SDK middleware that resends a refused request to other models in a list. We are choosing among non-AWS routes to Claude and need to know what each one supports.

*Status.* No platform offers the feature beyond beta. It covers select models, and it works on the Messages API only. Teams building on Managed Agents won't have it.

*Broadest coverage.* Four routes support the same twelve models:

- Claude API
- Claude Models on Google Cloud (Anthropic managed)
- Claude Models on Google Cloud (Google managed)
- Microsoft Foundry (hosted on Anthropic)

The twelve are Claude Fable 5.2, 5.1 and 5; Claude Mythos 5.2, 5.1 and 5; Claude Opus 5.6, 5.5 and 5; Claude Sonnet 5.6 and 5.5; and Claude Haiku 5.5. Who manages the Google Cloud option makes no difference to this list.

*The exception.* Hosting does matter on Microsoft Foundry. Hosted on Azure, the list shrinks to five: Claude Opus 5.5, Opus 5, Sonnet 5.6, Sonnet 5.5, and Haiku 5.5. A team that depends on Claude Opus 5.6, or on any Fable or Mythos model, has no client-side fallback support there.

*If we defer the decision.* Claude Opus 5.5, Claude Opus 5, Claude Sonnet 5.5, and Claude Haiku 5.5 are supported on every listed platform. That includes both Foundry hostings, both Amazon Bedrock options, and Claude Platform on AWS, so a team that starts on one of those four keeps the feature whichever route we pick.